A municipal transit app reaches Claude through Claude Platform on AWS. Its developer borrowed a Terraform provider block from a Claude API project, organization ID included, and the configuration is refused.

Claude Platform on AWS has its own settings in the Anthropic Terraform provider (`anthropics/anthropic`, in beta). The block sets four arguments, fed here from variables that the configuration declares:

```hcl
provider "anthropic" {
  platform       = "aws"
  aws_region     = var.aws_region
  aws_account_id = var.aws_account_id
  workspace_id   = var.workspace_id
}
```

Both `organization_id` and `profile` are refused on this platform, so the borrowed lines have to go. The provider authenticates with AWS credentials in place of Claude API credentials. Fewer resources are available than on the Claude API, and the Terraform provider docs are the place to check whether the ones the app needs are among them.